**The progress heartbeat for long-running hooks**

The progress heartbeat is a signal that Claude Code sends every 30 seconds while hooks run long in `claude -p` and SDK sessions. It was added in Claude Code 2.1.323 (November 12, 2026). Its purpose was to keep a host, meaning the application running the session, from ending the turn as hung. A host such as Claude Desktop benefits once it includes that version.